The message `Permission to use mcp__workspace__bash has been denied.` in a Cowork session of the Claude Desktop app can come from a rule that never mentions Cowork. Claude Code extends whole-tool deny rules to Cowork's equivalents: denying `WebFetch` reaches `mcp__workspace__web_fetch`, and denying `Bash` reaches `mcp__workspace__bash`. Approvals are not extended, so allowing `Bash` does nothing for the Cowork shell tool. An administrator who wants shell commands stopped in Cowork can use a managed `Bash` deny rule.